# Worked Example: One Laptop, Two Claude Desktop Updates

Dana uses Claude Desktop on a Mac laptop for Cowork tasks and for coding in the Code tab. This example follows what the releases of 2026-09-04, v1.46388.1 and v1.46388.3, meant for her day.

**Morning.** She opened the laptop, and a Cowork scheduled task tried to run before her VPN was ready. It could not reach the model at all. Because v1.46388.1 had added automatic re-runs for that case, spaced at 5, 15, and 30 minutes, the task was set to try again without her help.

**Midday.** She wanted Cowork to sort documents scattered across her home folder. Version 1.46388.3 had made that folder attachable, along with the macOS Library folder, whole drives, and, on Windows, Documents and AppData. Attaching it did not open everything inside. Claude's own configuration and session data stayed off-limits, and so did certain credential and shell-startup locations, including her SSH keys, her AWS and Google Cloud credentials, and her zsh profile file. Bash and PowerShell profile files were covered in the same way.

**Afternoon.** She started a long task in the Code tab and stepped away. Keep-awake, new in v1.46388.1, prevented idle sleep while Claude worked there. Under Settings > Claude Code she found "Keep computer awake while Claude works" and its "Keep awake on battery power" option. The session menu offered "Keep computer awake for this session", and a one-time notice appeared after the long task.

**Evening.** She looked for a way to flag a chat to revisit and could not find "Mark as unread". Version 1.46388.1 had removed that action for chats.